`created_at` and `updated_at` record when a Claude Tag Bundle credential was added and when it last changed. A third field, `last_used_at`, records when it was last used. The Claude Tag API (beta, Claude Enterprise organizations only) returns all three as RFC 3339 timestamps. `last_used_at` has two caveats: it is `null` until the credential's first use, shown as `None` in the Python SDK, and it can lag behind the latest use.